**Why the script keeps running**

Lena, a data analyst, started a Python job that has Claude write a report summary, critique it and rewrite it. Much later it is still producing new versions, and she expected it to give up after a few tries.

She is running `loop(task, evaluator_prompt, generator_prompt)` from the Claude Cookbook's evaluator-optimizer recipe (December 2024). The function generates a first attempt and then enters `while True`, where the evaluating call judges the current result:

```python
while True:
    evaluation, feedback = evaluate(evaluator_prompt, result, task)
    if evaluation == "PASS":
        return result, chain_of_thought
```

Only the verdict `"PASS"` returns the final result along with `chain_of_thought`, the record of attempts. Any other verdict, including NEEDS_IMPROVEMENT or FAIL, triggers a new generation. The recipe's loop has no maximum iteration count, so it runs until the evaluator outputs PASS. If Lena wants a limit on attempts, she has to add it herself.